A junior banker divides EBITDA by revenue on her calculator and gets a figure different from a margin she was handed. She needs to know which number belongs on the company profile.

The S&P Global plugin's tear-sheet skill, in Anthropic's anthropics/financial-services repository, gives Claude a rule for this during its Step 3b calculation pass. Claude verifies that EBITDA Margin = EBITDA / Revenue and that Gross Margin = Gross Profit / Revenue, and checks other margins the same way. When the computed margin doesn't match the raw numbers, the computation from raw components is the one to use.

Growth rates get similar treatment. Claude verifies that year-over-year growth = (Current − Prior) / Prior, and it is told not to rely on pre-computed growth rates if the underlying values are available. The skill's example row shows such a calculation:

```
revenue_growth_fy2024,12.3%,(current-prior)/prior,"13159/11716"
```